**If I ask the Lovable plugin in Claude Code to change an app I've already built, I get to see the code changes before deciding to publish, correct?**

Correct. The Lovable plugin's `/lovable:iterate` command sends your change request to an existing Lovable project, for instance "add dark mode to my project". It then shows the changes as unified diffs, a text format that marks added and removed lines, so you can review them. After reviewing, you choose the next step: continue refining with further requests, or publish. Should you decide to publish, the plugin asks for your confirmation before it pushes to a public URL.